What should a developer write when a teammate asks, "Which of these speedups can't break anything?" The question comes up at a company whose language-learning app generates practice dialogues through the Claude API. The developer has three ideas, none of them yet run against the eval, the app's scored set of test dialogues. One seems very low-risk.

Calling that one "free" or "safe" would overstate what anyone knows. A latency change to a Claude API workload earns those words only after the eval shows that quality held, and a change that adds no cost can still alter answers. The accurate description is "least likely to change the answers", paired with what would check it.

His reply reads: "This one is least likely to change the answers. Running it beside the current setup on our dialogue eval would check that." Until then he tags it *proposed*, or *quality not checked* once timed.